On her first day with an event-planning company, a contract developer is asked to automate a list of its internal Claude plugins and later publish updates. She has no credential for this and doesn't know whom to ask.

The person to ask is the primary owner of the company's Claude Enterprise organization, who creates the scoped Enterprise Admin API key that Plugins API calls require. Her request should name the scopes she needs. `GET` endpoints accept `read:plugins`, which suits the inventory, while `POST` and `DELETE` endpoints accept `write:plugins`, which suits publishing. Some endpoints also accept other scopes. She should confirm the organization type first, because the Plugins API is available only to Claude Enterprise organizations. Claude Platform (Claude Console) organizations and organizations with HIPAA readiness enabled cannot use it.